Most bookings at Marco's driving school begin with a chat message. He wants ads on Facebook and Instagram that open a conversation or collect a name and phone number, and he wants to manage them by talking to Claude.

Social Ads by OG, a plugin in the Claude marketplace, includes a component called `meta-ads`, listed as "Meta Ads (Facebook and Instagram) with Opus Growth". It covers click-to-WhatsApp, Messenger and Instagram Direct ads, which fit Marco's chat-first customers, and lead forms for collecting details. The same component handles the structure of an account (campaigns, ad sets and ads), Instagram post ads, audiences, pixels and conversions. The plugin acts on Marco's live account; a new campaign starts paused, and changes to the account show a preview first.